**Q: Porting our Claude Tag domain entry code from Go to C# and Rust. Do the field names carry over?**

From Go to C#, yes: both SDKs name the API's `match` field `Match` and its `action` field `Action`. Rust differs, because it names `match` as `request_match`.

These two fields deserve care in a port, since they define a duplicate. Two domain entries in one Bundle clash when they have the same `match` and `action`, and the Claude Tag API then returns `domain_already_exists` with status `409`. The order of the lists inside `match` is ignored, so any comparison logic that you port should ignore it too. Install the latest SDK version first. The API is in beta and limited to Claude Enterprise organizations.